**Four `ant` auth fixes that look right and fail**

Each attempt below concerns `ant`, the Claude API's command-line tool, where a profile is a named set of stored settings and tokens.

**1. Blanking a stale key.** An old `ANTHROPIC_API_KEY` is overriding your login, so you set `ANTHROPIC_API_KEY=""`. The empty variable keeps its place in the precedence order, and `ant` authenticates with an empty key. Unset it, or remove it for one command:

```sh
env -u ANTHROPIC_API_KEY -u ANTHROPIC_AUTH_TOKEN ant models list
```

**2. Editing the workspace and stopping there.** A config edit leaves credentials that were already issued bound to their old target. A new login under the same profile mints a token for the new workspace:

```sh
ant profile set workspace_id wrkspc_01... --profile dev
ant auth login --profile dev
```

**3. Exporting `ANTHROPIC_WORKSPACE_ID` for federation.** Workload Identity Federation is the sign-in method for CI, servers and containers, and some federation rules need a workspace ID. With no profile in play, `ant` leaves that variable out of the exchange. Store `workspace_id` in a federation profile and set `ANTHROPIC_PROFILE` to that profile's name.

**4. Running a daily command to keep a login alive.** The refresh token from `ant auth login` has a hard expiry that does not slide forward with use, so a scheduled call buys no extra time. When a profile that used to work begins failing auth, run `ant auth login` again before investigating anything else. Users of the Ruby gem should check the Ruby SDK's own guidance first.